Spreading a job across several agents in Claude Managed Agents takes three pieces of setup. The session gets a budget, since each agent participating in a run consumes tokens (the amount is given in cents). The system prompt gets a line describing the kinds of tasks that warrant a workflow run. The agent config gets the setting that enables dynamic workflows, under the type `multiagent_20261001`:

```yaml
multiagent:
  type: "multiagent_20261001"
  workflows: {type: "enabled"}
```